Rafael runs a Claude Code workflow that launches a dozen agents together, each beginning with the same long instructions before turning to a different module. He notices that they do not all start at the same instant and asks whether that is intended.

It is. Claude Code 2.1.229 improved workflow fan-outs, where one step spawns many sibling agents, by staggering siblings that share the same prompt prefix. The reason is cost: subsequent agents read the cached prompt prefix instead of paying for it again.

Should Rafael prefer no staggering, an environment variable set to zero disables it:

```bash
CLAUDE_CODE_WORKFLOW_PREFIX_STAGGER_MS=0
```

Turning it off removes the spacing that was added so later siblings could reuse the cached prefix.